**The two-question test for promptable offerings**

Classifying an offering on Claude Platform as promptable or non-promptable takes two questions about what end customers (your own customers) can do:

1. Can they tell Claude what to do in their own words?
2. Can they get back whatever they ask for?

Yes to both makes the offering promptable. No to one or both makes it non-promptable, with the condition that a "no" counts only if your product enforces it.